**Q: Claude Opus 5.5, coding agent, 16k vs 64k vs 128k output limit. Solve rates?**

At its default effort, `medium`, Claude Opus 5.5 solved 57.6% of tasks with a 16,384-token output cap, 75.6% with 64,000, and 68.9% with 128,000. These results come from Anthropic's internal set of about 130 repository tasks, run September 19, 2026, where a turn that reached the cap ended its attempt. The 16,384 figure averages two runs (58.2% and 57.0%). Don't conclude that 128,000 is worse than 64,000 because of the cap. Each of those figures is a single run, and no attempt was cut off at either setting, so the cap does not explain the gap between them.